New to a team that builds a screenplay-feedback tool, a junior developer sees the string `fast-mode-2026-02-01` in the code for Claude Opus 5 requests. It looks like a leftover version stamp, and he considers deleting it.

The string is a beta header. On Claude Platform, beta headers give access to experimental features and new model capabilities before they become part of the standard API. This one belongs to fast mode, which delivers up to 2.5x higher output tokens per second at premium pricing.

For Claude Opus 5, fast mode is a research preview on the Claude API, with access arranged through your account manager. Messages API requests to that model need the header along with `speed: "fast"`, so the line stays. Claude Fable 5.2, Claude Mythos 5.2, Claude Opus 5.6 and Claude Opus 5.5 are not listed as needing the header for fast mode.